A seller's disclosure cites a law in support of a point that looks wrong, and nobody on the buyer's team has the law's text at hand. The diligence-issue-extraction skill in Anthropic's corporate-legal plugin addresses this case, whether the citation comes from the user, a deal-team note or a sell-side disclosure. If the text is not available from a connected research tool or the virtual data room, Claude is told not to invent a description of the statute. It says the citation does not match what it would expect, marks it `[statute unretrieved — verify]`, and then retrieves and quotes the text, asks the user to paste it, or flags it for outside counsel. The skill's reasoning is that a confident wrong description of a real statute is worse than "I don't know", because a memo citing a fabricated subchapter is harder to un-believe than a gap.